Workload Identity Federation, abbreviated WIF, is one of three kinds of credentials that Claude Platform offers for authentication. The other two are API keys and interactive OAuth login. Every one of the three has its own cases for use, so a developer picks among them according to the situation at hand.